Writing a URL policy is the first of two safety steps for the beta SDK toolsets in Anthropic's Python and TypeScript SDKs. The policy is a check you configure for `navigate`, and the SDK checks no URL if it's missing. The second step concerns the browser profile: pick one that isn't signed in to any account whose data or actions you wouldn't hand to Claude. Complete both before running a driver against any browser other than a throwaway one.